After transferring cell-type labels from an atlas onto his tumor samples, an immunologist notices that the model is unsure about a large share of the cells. He wants to know whether something broke. The scArches reference in the scvi-tools skill of Anthropic's bio-research plugin gives a biological cause: many low-confidence predictions mean the query, the new dataset being mapped onto the pre-trained reference, contains novel cell types. The solution it lists is to manually annotate the low-confidence cells.

Its scANVI pipeline, used for label transfer, flags those cells by taking each cell's highest soft prediction score and comparing it with `confidence_threshold`, which defaults to 0.5:

```python
soft = query_model.predict(soft=True)
adata_query.obs["prediction_confidence"] = soft.max(axis=1)
adata_query.obs["confident"] = adata_query.obs["prediction_confidence"] >= confidence_threshold
```

The cells where `confident` is false are the ones he labels by hand.